Whether markup in a Claude app's reply can be previewed in place comes down to one check in the full viewer of the claude-api skill's hill-climbing eval report. If the assistant turn carries `attachments`, each artifact gets a single slot: the attachment is what renders, and fenced blocks in the text stay as plain source. If the turn has no attachments, any fenced `html`, `svg` or `json` block in its `content` gains an inline control without runner effort. That control is the "> Render" toggle.